The finance lead at a small wholesale distributor has moved the company's books onto NetSuite. She wants to know whether Claude's business overview can still show cash, money owed and profit, and which calls it would make to get them.

It can. In Anthropic's Small Business plugin, the business-pulse skill treats NetSuite as one of five peer ledgers, alongside MYOB, QuickBooks, Xero and Zoho Books, and whichever one is connected feeds the Cash & Finance section. For NetSuite, the skill's data_sources.md file uses a single row: cash, receivables and P&L (profit and loss) all come from `ns_runReport` or `ns_runCustomSuiteQL`. The note beside them reads "Same metrics, same section", so her NetSuite figures appear in the same part of the pulse, covering the same metrics, as another ledger's would.